A document controller working in Cowork wants to know what kind of file will turn up for each thing her colleagues download.

Claude for Manufacturing's shared reply rules say a document should be saved as a file wherever the person downloads from a file card, as in Cowork, and that the file should be one a plant opens without thinking about it:

- `.docx` for a controlled document: customer quote, supplier RFQ (request for quote) package, NCR (nonconformance report), escape notification, 8D, trade study memo.
- `.xlsx` for a table someone works in: internal cost sheet, bid comparison, ranked candidates, scrap or downtime lists.
- The HTML page, per `artifact-style.md`, for a report or dashboard.
- Its contract's format for a record, such as a contract payload, day record or register row.